**Blocking the mode that skips permission prompts**

An organization may not want anyone running Claude Code in the mode where nearly every action goes ahead with no prompt. That mode is `bypassPermissions`, best kept to isolated containers and virtual machines. Administrators can turn it off for the whole organization through managed settings by giving the value `"disable"` to the key `permissions.disableBypassPermissionsMode`.